**Running a mod's slash command while Claude is busy in Claude Code**

A user may want to trigger a command from a Claude Code mod while Claude is still working on a task. The mod allows that when it registers the command, by passing one more field to `$.command.register` in the `session.start` hook: `immediate: true`. Be aware that with this field set, Claude can read the text the command returns even if the `command.run` hook marks it `isTextDisplayOnly: true`. The JavaScript call:

```javascript
await $.command.register({
  name: 'standup',
  description: 'Summarize what changed today',
  immediate: true,
})
```